**More than working faster**

A special education teacher has picked up AI tips from short videos, and nearly all of them are about saving time. He would like to save time too, but he also wants to use these tools well and responsibly in his teaching.

AI Fluency for K-12 Educators on Claude Academy comes from a partnership with that wider aim. Anthropic and Teach For America built the course together, and their partnership reflects a shared commitment to expanding AI Fluency and to empowering educators in how they use AI. The commitment names four qualities: using AI effectively, efficiently, ethically, and safely in teaching practice.

Efficiency, the focus of his videos, is one of the four. The other three match what he found missing, which makes this course a suitable choice for him.